The effort setting and the system prompt both influence how much Claude reflects on tool results during interleaved thinking, which is the reasoning that happens between tool calls on supported models such as Claude Sonnet 5.6. Either one is the remedy when Claude moves on from a result too fast: raise effort, or add a system prompt line that asks for reflection. A step with no thinking is not unusual in itself, because Claude often skips thinking when the next call is obvious.